**How many labels can one Inference hooks file frame report, and can I treat that list as complete?**

Up to 16, and no. When `sensitivity_labels.type` is `found`, the `labels` list in the file frame holds the Microsoft Purview labels that Anthropic found in the upload. Your AI security server compares each entry's `label_id` with the GUIDs of the labels you block and denies on a match. The list can be incomplete or even empty, so a file with no match might still carry one of your blocked labels. If `labels` is empty, apply whatever policy you use for unlabeled files. Label reads are part of the file checks beta in Inference hooks, a Claude Enterprise feature.